**One template, many clients**

Suppose several client applications need the same dependable instructions, with specialist knowledge of a domain built in. Keeping those instructions in a single location means each application reuses them, results stay reliable from run to run, and one edit improves every client at once. These advantages of reusability, consistency, maintenance and captured expertise are what prompts defined on a Model Context Protocol (MCP) server deliver.